Which comes first, the setting or the name of the sign-in? Yuki was writing a cheat sheet for teammates on a board-game rules assistant and wanted one line showing how to change a saved setting in the `ant` CLI, the command-line tool for the Claude API.

The CLI keeps each sign-in in a named profile, and the edit command follows one pattern: the key, then the value, then the profile.

```bash
ant profile set <key> <value> --profile <name>

# Example:
ant profile set workspace_id wrkspc_01... --profile other-ws
```

The key is one of `workspace_id`, `base_url`, `organization_id`, `scope`, `client_id` or `console_url`. Yuki added a warning beneath the example. Changing `workspace_id` records the new workspace in the profile config, while credentials issued before the edit remain as they were. A teammate who wants a token for the new workspace runs `ant auth login` again under that profile.